**An HTTP hook for `PostToolUse` with a bearer token in Claude Code**

This Claude Code HTTP hook (`type: "http"`) posts `PostToolUse` events to an audit service and authenticates with a token from the `MY_TOKEN` environment variable:

```json
{
  "hooks": {
    "PostToolUse": [
      {
        "hooks": [
          {
            "type": "http",
            "url": "https://hooks.example.com/tool-use",
            "headers": {
              "Authorization": "Bearer $MY_TOKEN"
            },
            "allowedEnvVars": ["MY_TOKEN"]
          }
        ]
      }
    ]
  }
}
```

The `url` field names the endpoint, and `headers` carries the `Authorization` value. `MY_TOKEN` must appear in `allowedEnvVars`, since only the variables listed there are resolved in header values.